**Most of the sites I want Claude Code to work on are behind a login. Do I have to give it my passwords before it can use Chrome?**

No. When Claude Code is connected to your browser through the Claude in Chrome extension, Claude shares the browser's login state. Any site you're already signed into is reachable, so the practical step is to sign in yourself beforehand. Claude opens new tabs for its browser tasks and works in those.

If Claude does land on a login page, or meets a CAPTCHA, it pauses and asks you to deal with it by hand. Keep in mind what shared login state implies: the access covers every site where your browser is currently signed in. Run `/chrome` in Claude Code to manage permissions.